**Q: What does `skills/get` return? Different schema from the list call?**

No, the entry has the same shape. In the MCP Skills extension (`io.modelcontextprotocol/skills`), the `skills/get` response puts the skill entry under `result.skill`, and that entry looks like one item from `skills/list`: the `uri` of the skill's `SKILL.md`, its `frontmatter`, and `resources`, which is either the complete file manifest or `"dynamic"` for generated content.

Next to `result.skill` you get `resultType: "complete"`, `ttlMs`, and `cacheScope`. The last two describe freshness and sharing and do not provide content integrity. The method also serves a second purpose: a client that already holds an entry can call `skills/get` again to refresh it.